An application that traces an operation named `summarize_issues` with OpenTelemetry may want the Claude API work to appear within it. The way to get there is to make the Anthropic SDK call while inside that span. The trace then reads from the outside in: `summarize_issues` holds the SDK span, and the SDK span holds the API span. This Go version opens the outer span of the nested structure; the app must also have registered a propagator with `otel.SetTextMapPropagator(propagation.TraceContext{})`.

```go
ctx, span := otel.Tracer("my-service").Start(ctx, "summarize_issues")
defer span.End()
// ... pass this ctx to the SDK call ...
```